A winery's membership app lives in `us-west-1` (N. California), and its developer would like Claude's tasting-note requests to go directly to that one region.

For the Messages API on Claude in Amazon Bedrock (`bedrock-mantle`), that option is marked "In-region only", meaning direct single-region routing without an inference profile. N. California doesn't carry the mark. It lists Global and US, where US is the inference profile that routes across several regions in that geography.

| Region | Endpoint types |
| --- | --- |
| `us-east-1` (N. Virginia) | Global, US, In-region only |
| `us-east-2` (Ohio) | Global, US, In-region only |
| `us-west-2` (Oregon) | Global, US, In-region only |
| `us-west-1` (N. California) | Global, US |
| `ca-central-1` (Canada Central) | Global, US |
| `ca-west-1` (Calgary) | Global |

The developer can stay in N. California with Global or US, or send the calls to Oregon, Ohio or N. Virginia for direct routing.